Scope names in the Zoom Auto Dialer API are defined separately for each operation, according to the Auto Dialer reference in the Zoom plugin for Claude, and they are frequently granular. The reference's endpoint tables list methods, paths, summaries and operation IDs, but not scopes. Its instruction is to check the operation's page on the Zoom API Hub for the exact scopes before implementation.